A quality manager setting up an AI assistant for her plant wants to check what it has written before she relies on it, and she doesn't want to hunt through a folder to do so.

The `onboarding` skill of the Claude for Manufacturing plugin, published in Anthropic's GitHub repository anthropics/claude-plugins-official, covers this with an output rule. It tells Claude to print every document the skill produces in the reply, in full. Claude may also save a copy as a Word or Excel file, never as `.txt`, but a file offered instead of the reply is not allowed.

The skill's reasoning is that the person reads the reply, and every delimited block and outbound check lives there. In its words, "a document only on disk has been neither seen nor checked." A saved copy is an extra, and the reply is what she reviews.